An auction house's cataloging agent looks up past sale prices through the house's own code, and some actions, such as publishing a lot, need a specialist's approval. The developer is unsure what to send back in each case.

In a Claude Managed Agents session (beta, header `managed-agents-2026-04-01`) with async tools, where the agent continues while calls run, the client keeps an event stream open and replies with two event types:

- For an `agent.custom_tool_use` call that is allowed, it starts the tool and sends `user.custom_tool_result` once the tool completes.
- For an `agent.tool_use`, `agent.mcp_tool_use` or `agent.custom_tool_use` call whose `evaluated_permission` is `ask`, it reviews the call and sends `user.tool_confirmation` with the decision.

During a price lookup or a specialist's review, the client goes on reading the stream. A custom tool call that needs confirmation gets its confirmation before its result.